# Design note: a shared helper mod for Claude Code

**Goal.** One Claude Code mod (a plugin with a TypeScript hooks module) adds a namespace to the mods API in `engine.create`. Other mods call its methods from their hooks to record short notes, and several sessions may update the notes at once.

**Storage.** The notes go in `$.store`. We considered a file and rejected it: `$.fs.write` overwrites content in place with no atomicity, which leaves a window in which another process reads a half-written file. `$.store` is the place for data that more than one session changes.

**Calling context.** A method on our namespace doesn't always act as our mod. When another mod's hook invokes it, its `$` calls run in that hook's context until all hooks on the event have returned. Two consequences shape the design:

- A relative path resolves against the calling hook's working directory, so the methods avoid assuming which directory that is.
- `$.prompt.submit` rejects while the turn waits on the calling hook, so the methods don't depend on submitting a prompt during that window.

Calls made after the hooks return run in our own context.

**Skipping other mods.** An early draft used `next.to` to jump over other mods' hooks. That call is open only to a mod in the `prepend` or `append` tier. Who can put us there follows from the scope of `prependPlugins` or `appendPlugins`, and the tiers each one can skip to appear in the `to` entry under `type Next<` in the type declarations. We won't rely on `next.to` until the placement is settled.